Whether a tool gets called and whether its arguments match the schema are separate questions in the Claude API. Claude Opus 5.6 offers no way to force the call through `tool_choice`, because types `any` and `tool` return a 400. Argument validity is still available there: with `tool_choice` at `auto`, a tool marked `strict: true` receives schema-valid arguments, provided `stop_reason` is `tool_use`. An application moving from Claude Fable 5, which accepts `any` together with `strict: true`, keeps the `strict` setting and drops `any`, since that combination applies only where forced tool use is supported.